Testing counts as part of effective tool use on the Claude API. Its goal is to verify that Claude uses the developer's tools correctly in various scenarios. For a `get_weather` tool, a developer might try a prompt that names a city, one that asks for Fahrenheit, one that omits the location, and one that has nothing to do with weather. In each case the developer looks at whether Claude called the tool and which inputs it supplied.